**Q: We fixed the exported files after our brand audit, so the website must be clean now too. Anything else to check?**

Not necessarily clean. Exported files are one step removed from what customers see, and a file can be corrected while the published page still shows the old version. Claude in Chrome can open the live pages and run the same brand checks against what renders there. Give it a list of URLs, such as a CSV file, and follow up in the audit conversation:

```
For each high-confidence violation, open the live page listed in asset-urls.csv in Chrome and tell me whether the published version has the same issue or has already been corrected.
```